Arriving at the lab with a very specific hypothesis, in place of a lot of trial and error, is the shift that Sarah Kummerfeld of the Garvan Institute of Medical Research described for designing new drugs. Her account pairs two kinds of tool: a large language model to help identify the target, followed by protein structure prediction tools with which researchers design new antibodies. Speaking to Anthropic, Kummerfeld named the concept that she saw becoming real as rational drug design.